**Migration checklist: re-testing effort after a Claude model change**

A team that moves a route from `claude-opus-4-8` to `claude-opus-5-6` should not carry its old effort value across untested. Effort is the Claude Platform setting that governs how many tokens Claude spends on a response, and every model has its own calibration. The label `medium` can therefore behave differently on the new model. The check for this is an effort sweep, in which one prompt is sent at each effort level and the tokens and time are compared.

1. **Confirm the trigger.** Adopting a model and tuning a route in an application are the two occasions that call for a sweep.
2. **Confirm the model.** The supported models are `claude-fable-5-2`, `claude-fable-5-1`, `claude-fable-5`, `claude-mythos-5-2`, `claude-mythos-5-1`, `claude-mythos-5`, `claude-mythos-preview`, `claude-opus-5-6`, `claude-opus-5-5`, `claude-opus-5`, `claude-opus-4-8`, `claude-opus-4-7`, `claude-opus-4-6`, `claude-opus-4-5-20251101`, `claude-sonnet-5-6`, `claude-sonnet-5-5`, `claude-sonnet-5`, `claude-sonnet-4-6` and `claude-haiku-5-5`.
3. **Trim the levels.** In ascending order they are `low`, `medium`, `high`, `xhigh` and `max`. Being on the supported list does not guarantee all five, because some models lack `xhigh` or `max`. Take any missing level out of the sweep.
4. **Confirm the platform.** The status is stable on the Claude API, Claude Platform on AWS, Amazon Bedrock, Amazon Bedrock (bedrock-runtime), Microsoft Foundry, and Claude Models on Google Cloud in both its Anthropic managed and Google managed forms. It is eligible for zero data retention (ZDR), with restrictions that apply to Covered Models.
5. **Pick the inputs.** Pull real requests from the route that is being migrated rather than using a sample prompt.
6. **Read the output.** Token counts and timings are only part of the comparison, so go through the answers themselves before choosing a level.